**Routing and platform availability for auto mode checks**

Two questions come up when a Claude Code auto mode problem seems to sit upstream of the LLM gateway. Does the gateway's route finish at a Claude model, using a format that the upstream accepts? And have auto mode's server-side checks arrived on that platform yet? They might not have. Both questions are prompted by the same observation in the gateway logs: the response coming from the upstream contains no `safeguard_results` field.